Dmitri blocked Claude Code from reading his secrets folder months ago by adding this permission rule to `permissions.deny`:

```text
Read(~/secrets/**)
```

Today he asks Claude to create a blank template file in that folder, and the attempt is blocked. He is puzzled, since he denied only reading.

This is how Claude Code is designed to behave. A `Read(...)` deny rule also blocks the Edit and Write tools on the same path, and that includes creating a new file there. The reason is that both tools change content Claude has to be able to read back.

One version condition applies: for the Write tool, which creates or overwrites files, the `Read` deny check requires Claude Code v2.1.228 or later. To get his template, Dmitri can have Claude write it to a path the deny rule doesn't match, or narrow the rule's pattern.